Higher `effort` levels can make a tool-using Claude request more active and more descriptive. Effort, passed as `output_config.effort` in the Messages API, controls token spending on supported models such as Claude Opus 4.7 and Claude Sonnet 5. When it goes up, the model might call tools more often, lay out its plan before it acts, summarize its changes in detail and write more comprehensive code comments. Each of these is a possible effect, with no guarantee that it appears in a given response.